**Q: Sometimes an AI makes things up, sometimes it just agrees with me, and sometimes it seems slanted. Where can I learn about these problems?**

Three explainers in Claude Academy's AI Fluency collection address failure modes like these. "Why do AI models hallucinate?" explains what researchers mean by hallucination, why it may occur, and tactics for spotting it in your conversations. "What is sycophancy in AI models?" covers what the term means, when sycophancy is more likely to show up, and tactics for steering AI towards truth. "Why does bias exist in AI models?" describes what bias is, why it may occur, and tactics for noticing it in your AI conversations.